A yoga instructor collects class fees by sending students a link to pay through Cashfree. One week a workshop is called off. She needs to withdraw its link, check which orders came through it, and issue a new link for the replacement date.

The Cashfree connector for Claude, listed on the Claude marketplace, includes four tools whose names refer to payment links:

- `create_payment_link`
- `cancel_payment_link`
- `fetch_payment_link_details`
- `get_orders_for_a_payment_link`

Going by their names, these cover her week. One cancels a link, one fetches a link's details, one gets the orders tied to a link, and one creates a link. Payment links are also among the merchant dashboard data that the listing says the connector makes accessible. She connects Claude with Cashfree through "Add to Claude" on the listing page and then handles the links through natural conversation.